`attachments: Attachment[]` on a hillclimb `Turn` is optional and holds artifacts produced or consumed at that step of an eval transcript, such as files the model wrote or generated plots. The report built by the Claude API skill's tooling renders them below the turn's content. In state schema v2, each `Attachment` has a `ref`, with optional `kind` and `alt`.

```json
{ "role": "assistant",
  "content": "Saved the chart.",
  "attachments": [{ "kind": "image", "ref": "out/sales.png" }] }
```